**Decision Guide: Which Claude Product Fits Your Team's Agent?**

A team that wants an AI agent working alongside several people needs a *multiplayer agent*, as Claude Academy's course on human-agent teams calls it. There are many ways to configure one. The questions below point to the Anthropic products that the course names.

**Do you want one of the most common setups?**
Look at Claude Tag or the Claude Managed Agents API. These two are the most common ways to configure a multiplayer agent, although they are not the only ones.

**Are you the person who will build the agent?**
Learn about Claude Managed Agents, a way for Claude to run an agent with its own tools and memory. The Academy tutorial "What is Claude Managed Agents?" gives a four-minute look at it and is meant for whoever builds the team's agent.

**Is yours an engineering team that works in Slack?**
Consider Claude Code in Slack, which gives engineering teams an agent that works from the team's Slack channels.

**Does the agent exist already but keep needing the same explanations?**
Write the explanation down for it. The rule is that once you have explained the same thing twice, you turn it into written instructions for the agent. Agent Skills serve this need: written skills let an agent reuse your team's ways of working. The Academy course "Introduction to agent skills" covers them for engineering teams.

| Need | Where to look |
|---|---|
| A common way to configure a multiplayer agent | Claude Tag or the Claude Managed Agents API |
| An agent with its own tools and memory | Claude Managed Agents |
| An engineering agent working from Slack channels | Claude Code in Slack |
| Reusable ways of working | Agent Skills |